**Letting users run admin skills but not write their own**

An organization may want people in Claude's Office add-ins to keep running admin-provisioned skills while being unable to create, edit, or upload skills themselves. Claude for M365 supports exactly that split: authoring can be blocked without touching how admin-provisioned skills run. The admin gets this result by adding the slug `skills.authoring` to the add-in's `disabled_features` configuration key.